**Proving an MCP client's identity with a key pair**

A Model Context Protocol (MCP) client can prove its identity to an authorization server with a signature. The private key on the client side signs a token, and the authorization server checks that signature against the client's registered public key. RFC 7523 defines this mechanism, called a JWT Bearer Assertion, and MCP clients use it through the OAuth Client Credentials extension.